**Q: New to Claude Code here. I've got changes ready and want to look for vulnerabilities before I commit. What do I actually do?**

Start a Claude Code session in your project. You can do that from the "Code" tab of Claude Desktop, or from a terminal by going to the project directory and running:

```
claude
```

Inside the session, enter the security review command:

```
/security-review
```

Claude then analyzes your codebase and identifies potential security concerns. Each issue it finds comes with a detailed explanation, so read through those before you commit. Treat the result as a complement to your usual security practices and manual code review, which you should still do.